**When a shared item arrives already on in Claude**

A notice saying that a newly shared skill is on means the recipient doesn't need to enable it, though they can still turn it off. This can happen on a Claude Enterprise plan when the recipient was named directly, the organization has security scanning turned on, and the scan of the skill passed with no warning. It applies even if the sharer's list displays the skill as a plugin. The case that qualifies is a skill shared on its own.